A crossword-clue generator's developer stores every record of Anthropic staff views in his own database and compares the copies week to week, hoping that this confirms the records. The comparison only shows that his copies match each other.

On Claude Platform these records are Access Transparency events: `anthropic_access` entries in the Compliance API Activity Feed, each marking a covered occasion when someone at Anthropic viewed your data. The means of verifying the events themselves is the transparency log.

Three things serve three purposes here. The Activity Feed is where he reads the events. The reason codes explain why an access happened. The transparency log is what he uses to verify an event.